**Q: How can an agent get from one executive to the other people at that executive's companies using only SEC tables?**

The Archil EDGAR demo in anthropics/claude-quickstarts does it with a join. Its `seed.py` first loads the SEC's insider transactions data sets: every Form 3, 4 and 5 since 2006 as quarterly tab-separated tables. Each quarter is about 10 MB zipped and 100 MB unpacked, with 80-odd quarters in all.

Three tables in each quarter join on `ACCESSION_NUMBER`:

- `REPORTINGOWNER.tsv` says who filed, with CIK, name, relationship and title.
- `SUBMISSION.tsv` says which company.
- `NONDERIV_TRANS.tsv` says what they traded.

That join lets an agent walk from a person to their companies, and from there to the other people at those companies.